Waiting for a `session.status_idle` event before approving tool calls is unreliable in Claude Managed Agents (beta, Claude API). Its `stop_reason.event_ids` field can list the id of the call in question, yet the event may be long delayed or may not arrive at all. The trigger to act on is the tool-use event itself (`agent.tool_use`, `agent.mcp_tool_use` or `agent.custom_tool_use`): once one shows `evaluated_permission` equal to `ask`, the client should reply right away with a `user.tool_confirmation`.